**Q: I use Claude for code, research summaries, and the odd blog post. Is there one verification method that people use for all of that?**

Participants in Anthropic's Education Report "How people check Claude's work" did not rely on a single method. Among the 129 Claude Academy users interviewed, the external source of truth, meaning the thing outside the conversation that Claude's output was compared against, depended on the task:

- **Code:** tests were usually involved.
- **Research and analysis:** people leaned on cross-checks against sources and on second opinions.
- **Writing:** people leaned on domain knowledge and a careful read by a peer for fit.

Following that pattern, you would run tests on your code, compare the research summaries with their sources, and have a colleague read the blog post. The sample was mostly experienced daily users, so it illustrates good practice without showing how common each method is elsewhere.